Gate 4 in the quote-build skill of Claude for Manufacturing is where the estimator may release a path A line, one priced from text specifications with no drawing, as a budgetary estimate. No release, override or Gate 3 approval turns it into a firm quote. If asked to make it firm, the skill tells Claude to say in one line that a firm quote needs a drawing, and that the drawing goes back to `rfq-to-quote` step 7 as path C2.